**Q: I've registered the GitHub Actions issuer in the Claude Console for Claude Code Action. How do I tie that to my particular repository and workspace?**

Two more objects finish the Workload Identity Federation setup, which lets Claude Code Action trade a GitHub OIDC token for a short-lived Anthropic access token.

Create a service account under Settings → Service accounts and add it to the workspace it should act in. Note its ID, which has the form `svac_...`.

Then create a federation rule that targets that service account and is matched to your repository's OIDC claims. One example of a match is a subject prefix like this:

```
repo:your-org/your-repo:
```

Note the rule's ID as well, which has the form `fdrl_...`. Both IDs are later passed to the action as workflow inputs.